# Choosing Between `/btw`, `/compact`, and `/clear` in Claude Code

A long Claude Code session fills its context window, the space that holds the conversation. Four commands help you manage that space, and the right one depends on whether you want to measure, avoid adding, shrink, or start over.

**Measure first with `/context`.** It draws current usage as a colored grid and adds optimization suggestions covering context-heavy tools, memory bloat, and capacity warnings. If the conversation has grown past the window, the output warns how far over the limit you are and names the command that frees space. Fullscreen mode collapses the per-item breakdown so the grid stays visible, and `/context all` expands it.

Then pick by situation:

| Situation | Command | Result |
| :- | :- | :- |
| You have a passing question about the session | `/btw [question]` | The side question is not added to the conversation. |
| The task continues but needs room | `/compact [instructions]` | The conversation so far is summarized. |
| The task is finished | `/clear [name]` | A new conversation starts with empty context. |

The choice between the last two turns on continuity. To free context while continuing the same conversation, use `/compact`, optionally with focus instructions for the summary:

```
/compact focus on the database schema decisions
```

Use `/clear` (aliases `/reset` and `/new`) when the next task needs none of the earlier discussion. Its optional name labels the conversation you are leaving, not the new one:

```
/clear schema-design
```

The label appears in the `/resume` picker. You can return to the old conversation with `/resume`, or restore it from the rewind menu's previous-session entry, which works only within the same Claude Code process.